Older sessions can still hold a tool that an administrator has just removed from an agent flagged by risk detection in Claude Managed Agents. The reason is that a session carries its starting set of tools regardless of later edits to the agent. To close that gap, interrupt the sessions still running, then give every session of the agent either a tool update or an archive, remembering that archiving can't be reversed and may cost the session its files. This work is the **Update existing sessions** step of the investigation.